**If I `/fork` a Claude Code session mid-task, will the copy edit the same files the original is working on?**

That risk was addressed in Claude Code v2.1.221. `/fork` starts a copy of the conversation as another session, and that release began instructing the copy to isolate its work from the original. The copy creates its own git worktree before making code changes, stays out of the original session's worktree, and bases a new branch on the original's branch when its task builds on that work.

The isolation takes the form of an instruction that Claude Code gives the copy. Before v2.1.221 the copy received no such instruction and could end up editing the worktree or checkout that the original session was still working in.